A container is still active even though you paused its agent on a self-hosted Claude Managed Agents server. Ask three questions. Was the sandbox's session terminated, archived or deleted? Did its worker lose its connection to the server? Was its work item force-stopped, possibly by code in the sandbox? A yes to any of them is a known case in which a sandbox keeps running after the agent's status reaches `paused`.